# Identifying the kind of an unfamiliar Security posture control

Security posture in claude.ai evaluates a list of controls, each being one recommended setting or practice. All controls share two properties: a display name, and an identifier that does not differ between organizations. Beyond that they vary, because a current value (`current_value`) and a recommended value (`desired_state`) are possible parts of a control and not guaranteed ones. Two questions reveal the kind of control in front of you.

**Is there a recommended value?** If there is none, nothing exists to measure against, and the control is information-only. `allowed_invite_domains` is an example. Security posture reports it without rating it, and its result is `descriptive`. Adding an attestation (a person's recorded statement about the control) leaves that result as it is.

**Can Anthropic read the setting?** If it cannot, for example because the setting lives in another vendor's console, the control is manual and a person decides its result. `oauth_conditional_access` works this way. Its result is `not_attested` whenever no attestation is in effect. A control whose current value is checked against the recommended value automatically, such as `sso_enabled`, is an automatic control.

## Working backward from a result

Two results need care when you infer the kind from them.

- `not_attested` identifies a manual control. It tells you that no statement is in effect, and it does not tell you whether the setting is configured.
- `descriptive` does not prove that a control is information-only. The same result covers controls that do not apply and controls that could not be read.